Sign-ups for a cooking school's weekend classes have dipped, and Lena, who manages the school's website, wants to know which pages visitors arrive on, where they come from, and what they searched for.

She can ask Claude through `site-analytics`, a component of the Hermoso Ads Reporting plugin made by Hermoso AI. It reads the user's website analytics with Hermoso from three places. Google Analytics 4 supplies traffic and conversions, broken down by source, campaign and landing page. Google Search Console supplies queries and pages. Keyword Planner supplies search data.

For Lena, the landing-page and source breakdowns address where visitors arrive and where they come from, and the Search Console queries show what they searched for. The plugin is read-only and requires a Hermoso account, which is free to start.